To have Claude sharpen their ideas about where AI fits, a scientist can begin a fresh chat at claude.ai, state their role and research area, and say they are deciding what to use AI for. Three labeled lines of notes follow: "What takes too long", "What I would do instead" and "What I want to keep doing myself". The message closes by requesting advice on how AI can best help, telling Claude to think ambitiously and push the scientist's thinking forward. This prompt pattern comes from "Come up with starting use cases for AI" in Claude Academy's AI Fluency for Scientists (beta).